A request to Claude can come back as an ordinary response, with no error raised, and still have been declined. This happens on some Claude models, where safety classifiers are able to decline a request. An application therefore has to examine normal responses to detect such a decline. Claude Platform calls this behavior classifier refusals.